# The life of a workflow run, from message to result

Follow one request through Claude Managed Agents (beta, header `managed-agents-2026-04-01`). The agent has dynamic workflows enabled, which requires the `multiagent_20261001` type. That type is not available on Amazon Bedrock.

**1. The request.** A developer sends a `user.message` asking for three hundred support transcripts to be checked against a style guide. Nothing else is called. Starting a run takes no additional API call, because the agent itself determines whether a run is warranted and when to begin one. The developer's influence is wording: a description of when to use a run, placed in that message or in the agent's system prompt.

**2. The program.** If the agent opts for a run, it writes a workflow, which is a program that runs many agents in phases and combines what they return.

**3. The execution.** The server executes that program in the background, and this execution is the workflow run. Meanwhile the agent may continue working or end its turn. The run's agents can work at the same time, so the transcripts may be finished sooner than if a single agent read them one after another.

**4. The tool calls.** Permission policies take effect here, on the tools that the run's agents call. They did not apply to the act of starting the run.

**5. The view from outside.** Events about the run arrive on the session's event stream. For more detail, each agent in the run works in a session thread, and every agent's thread has an event stream of its own. The developer can list a run's threads, read them and stream them. Session threads in multiagent orchestration can also be interrupted or archived, and tool permissions can be handled across them.